With time to set up only a couple of tool connections this sprint, platform engineer Sanjay wants to know which ones pay off for which task. Anthropic's knowledge-work engineering plugin (`anthropics/knowledge-work-plugins`) pairs each activity with the connectors that enhance it. Standup updates draw on source control, a project tracker and chat. Code review uses source control to pull PRs automatically. Debug sessions use monitoring to pull logs and metrics. Architecture decisions use a knowledge base to find prior ADRs. Incident response draws on monitoring, incident management and chat. Deploy checklists use CI/CD and source control. Source control turns up in three of the six, so Sanjay connects it first and monitoring second. Everything still works standalone in the meantime.